A logistics company runs its shipment-email classifier on Claude through Bedrock. Finance wants a figure for testing a new prompt, and an engineer has measured token counts from a short trial run. She is about to multiply them by Anthropic's listed per-token prices.

Those listed prices are first-party pricing. The dollar cost of a full eval run is tokens times the per-token prices for the provider the app uses, and first-party prices do not necessarily apply on Bedrock, Vertex, or another provider. An estimate for such an app needs that provider's rate card, its own list of prices.

The engineer keeps her measured token counts, since they come from the actual `usage` of the pilot (the trial run). She gets the company's Bedrock rate card and prices the `usage` fields against it. A team running Claude on Vertex would do the same with its Vertex rate card.